**What do I pay for when Claude shows thinking titles: the visible lines or the reasoning behind them?**

The reasoning behind them. A Messages API request that uses thinking titles is billed for the full thinking tokens. Titles are brief status lines streamed while Claude thinks, and they take the place of the summary in each thinking block. The short length of that visible text doesn't set the charge. A response that displays two one-sentence titles after long reasoning still costs all of its thinking tokens. The feature is in beta on Claude 4 and later models, and it requires streaming, `thinking.display` set to `"titles"`, and the `thinking-display-titles-2026-12-01` header on each request.